Re-running `./agents/setup.sh` in the Sentry triage Managed Agents quickstart does two things: it publishes file edits as a new agent version, and it re-pins the deployment through `deploy.py`. The script relies on `ant apply`, which may print `refusing to apply`. In that case the quickstart's CLAUDE.md tells Claude to show the user the reason before reaching for `--force`.